**A claude.ai label that says nothing about API write access**

An administrator looking at an allow rule in claude.ai may see it marked **Read-only** and conclude that code can't modify it. That label only describes which methods the domain entry allows. Claude Tag read-only mode is a separate thing again and doesn't answer the question either. Whether a Bundle's entry is locked against updates and deletes in the Claude Tag API (beta, Claude Enterprise organizations only) is reported by an unrelated Boolean: `read_only`, which Java and PHP call `readOnly` and C# and Go call `ReadOnly`.